**Q: After years of negotiating, I know our stated positions and our signed terms don't always match. How does the commercial-legal plugin capture that?**

It records both. The practice profile of the commercial-legal plugin (Anthropic's claude-for-legal GitHub repository) gives clauses such as limitation of liability four fields: the standard position, acceptable fallbacks (what signed agreements show the team actually accepts), never-accept positions and accepted carveouts.

A note beneath them captures any delta between stated and actual positions found in the seed documents, the agreements you share during setup. The template's example reads: "Stated standard is a 12-month cap. 3 of 5 reviewed agreements closed at 24 months. Treating 24 months as an acceptable fallback."

Governing law and venue is handled differently, sorted into Preferred, Acceptable, Escalate and Never lists.